**Decision guide: archive, merge or permanently delete a HubSpot record**

The endpoint reference in the hubspot-api skill, part of the hubspot plugin in Anthropic's claude-tag-plugins repository, lists several HubSpot CRM API calls that remove or combine records. They differ in scope and in whether they can be undone.

*One record should be archived.* Send `DELETE /crm/v3/objects/{type}/{id}`. Despite the HTTP verb, this is an archive, or soft delete, and the record stays in the recycle bin for about 90 days.

*Many records should be archived.* Send a POST to `/crm/v3/objects/{type}/batch/archive`. It is one of five batch endpoints, alongside `read`, `create`, `update` and `upsert`, and every one of them accepts at most 100 inputs. A batch call succeeds or fails input by input, so read `status` and `errors` in the response.

*Two records should become one.* Use the merge endpoint, whose body names the primary record and the record to merge:

```
POST /crm/v3/objects/{type}/merge
{"primaryObjectId","objectIdToMerge"}
```

*A permanent GDPR delete is intended.* Only then use `POST /crm/v3/objects/{type}/gdpr-delete`, with either `{objectId}` or `{idProperty, objectId}` as the body. The reference marks this call as irreversible.

In each path, `{type}` stands for an object type, because the v3 object endpoints share one shape. The reference lists sales and support objects (`contacts`, `companies`, `leads`, `deals`, `tickets`, `goals`, `feedback_submissions`), commerce objects (`products`, `line_items`, `quotes`, `orders`, `carts`) and activity objects (`calls`, `emails`, `meetings`, `notes`, `tasks`, `communications`). Custom objects follow the same shape and appear as `2-<n>` or `p_<name>`.